A project coordinator at a small architecture firm spends most of her week in client calls and design reviews. She already uses Claude for drafting, but she wonders whether any add-on in Claude's marketplace is built around what gets said and decided in meetings.

Tana is one such listing in the Claude marketplace on claude.com. Its tagline is "Your meetings, decisions, and docs as Claude context." According to its listing, Tana turns meetings into shipped work and structured knowledge. The coordinator can find it at claude.com/marketplace/plugins/tana, where the page offers an Add to Claude button. The listing presents Tana as a way to hand Claude the record of her meetings, the decisions made in them, and her documents as context.